The `tres-invoice-bill-matching` skill (TRES Finance plugin for Claude Code) tells Claude to list up to 5 candidate transactions for an invoice or bill, numbered. Each entry shows the transaction hash truncated like `0xabcd…1234`, the sender → recipient addresses shortened the same way, the token amount and symbol, the fiat value and the timestamp. Addresses and token amounts are included because they disambiguate transactions clustered near the same fiat amount. With no good matches, Claude says so and asks for a tx hash rather than dumping a big list.